Rosa maintains a billing service, and she has been burned by automated feedback that says "this could be improved" without saying where or why. She wants to know what a review from an AI helper will actually hand back before she adopts one.

The README of the PR Review Toolkit (`pr-review-toolkit`), a plugin in Anthropic's `claude-plugins-official` repository, answers this for all six of its review agents. According to that README, every agent returns structured, actionable output. Each finding identifies the issue clearly, points to a specific file and line, explains why the issue is a problem, and suggests an improvement. The findings are prioritized by severity. For Rosa, that means she can open the cited line, read the reasoning, and start with the most severe item.